**License and copyright of the S&P Global plugin**

Anthropic's anthropics/financial-services repository on GitHub includes partner-built plugins, and one of them is the S&P Global plugin, a set of pre-built skills that bring S&P Global's financial data and analytics into an AI workflow. Although the plugin sits in a repository under Anthropic's GitHub organization, its README names Kensho Technologies, LLC as the copyright holder.

The notice reads "Copyright 2026-present Kensho Technologies, LLC." Its starting year is fixed at 2026, while its end point is the word "present". The README defines that word: the present date is determined by the timestamp of the most recent commit in the repository. A commit is a recorded change in the repository's history, so the end of the range moves forward when a newer commit is made.

Distribution is governed by the Apache 2.0 License. The README restates the license's disclaimer: software distributed under it comes on an "AS IS" basis, "WITHOUT WARRANTIES OR CONDITIONS OF ANY KIND, either express or implied". Two exceptions qualify the disclaimer, namely where applicable law requires otherwise and where something has been agreed to in writing. For the specific language governing permissions and limitations, readers are directed to the license itself.

The plugin's makers describe their work as ongoing. They say that they are actively building additional skills and plugins across a range of financial workflows, and they invite users to tell them what would be most useful.